**Pairing Apple's on-device models with Claude**

The pairing of Apple's on-device models with Claude through Apple's Foundation Models framework is, in Anthropic's words from June 8, 2026, "one experience for the user, backed by the right model for each step." With Anthropic's Swift package for the framework, an app can use on-device models for fast, local tasks and hand more complex requests to Claude.